# Diagnoses and procedures compared in the ICD-10 Codes Connector

The ICD-10 Codes Connector, which belongs to the ICD-10 Codes plugin in the Claude marketplace, covers two code sets. One is ICD-10-CM, which holds diagnosis codes. The other is ICD-10-PCS, which holds procedure codes. The marketplace listing describes Claude's access to each as complete and says the sets are there for medical classification and billing.

That split between diagnosis and procedure also appears in the names of four of the connector's nine tools:

| | Diagnosis | Procedure |
|---|---|---|
| Code set | ICD-10-CM | ICD-10-PCS |
| Tool name ending in `by_code` | `search_diagnosis_by_code` | `search_procedure_by_code` |
| Tool name ending in `by_description` | `search_diagnosis_by_description` | `search_procedure_by_description` |

The two columns mirror each other. Each side has two search tools, and the names in a row differ only in the middle word.

Five further tools have names that refer to neither side:

- `get_hierarchy`
- `get_by_category`
- `get_by_body_system`
- `lookup_code`
- `validate_code`

Adding up the groups gives the full set: two diagnosis search tools, two procedure search tools and five others make nine. In the order of the marketplace listing for ICD-10 Codes, the three `get` tools come first, `lookup_code` follows, the diagnosis searches precede the procedure searches, and `validate_code` is last.